**Is a tool use its own trace? I keep mixing up the OpenTelemetry terms in Claude's tracing.**

A tool use is a span, not a trace. In OpenTelemetry tracing for Claude, a span is one step, and a model request and a tool use are both examples of such steps. A trace is the larger unit: the full record of one request as it passes through your system. So when one request through your system involves a model request, a tool use, and another model request, those are separate spans within a single trace. Open the trace to follow the request from start to finish, and look at a span to inspect one step.